Working with Google Ads, Meta Ads, TikTok Ads, LinkedIn Ads or Microsoft Ads from inside Claude is possible through a plugin offered in the Claude marketplace. Its listing names those five advertising services and cites 50+ platforms. The developer is Markifact, and the plugin is called Ads by Markifact.